**Which beta param type took over from the old PDF block alias?**

A project moving from a `0.x` release of the Anthropic Python SDK to version 1 may still annotate values with the old PDF block alias from the beta types. That alias no longer exists, and the name that those annotations and imports should point to is `anthropic.types.beta.BetaRequestDocumentBlockParam`. It replaces `anthropic.types.beta.BetaBase64PDFBlockParam`, one of the deprecated type aliases dropped in v1. The module path stays the same, so only the class name changes:

```python
from anthropic.types.beta import BetaRequestDocumentBlockParam
```